After a rebrand, Oskar wants to rename his accounting startup's skill from `invoice-checker` to `bill-auditor`. His plan is to change the name line at the top of SKILL.md and upload the folder as the next revision on the Claude API.

The Create Skill Version endpoint, `POST /v1/skills/{skill_id}/versions`, cannot be used for a rename. The `name` in the returned `SkillVersion` object is the Skill's immutable slug, written in kebab-case (lowercase words joined by hyphens). It was set when the Skill was created, from the `name` in the first upload's SKILL.md frontmatter or from its enclosing directory. Every later upload must resolve to that same value. Oskar leaves the frontmatter `name` as `invoice-checker` and limits the new version to changes in the instructions and supporting files.